A ferry operator lets staff ask Claude about sailing schedules stored on its own servers, and its lone infrastructure engineer updates the containers with a Docker pull. The pull finished without complaint, so she treats the new software as authentic.

A clean pull proves nothing about origin. For an MCP tunnel in Claude Enterprise, Anthropic's release workflow signs three artifacts: the Helm chart, the `tunnel-gateway` image (the proxy) and the `tunnel-client` image. Docker does not check those signatures, and neither do Helm or Argo CD, so the job falls to the operator.

She needs to verify the release before every install and every upgrade, using cosign 3 or later. The chart version and the three digests come from the MCP tunnel releases page. She deploys only when all three artifacts verify, and she deploys by those digests.